**I'm tallying assistant turns per model from Compliance API local session transcripts. Which messages belong in the count?**

Count assistant messages whose `provenance` is `null`. That value marks verified content captured by the Claude API, and on those assistant turns `model` names the model that served the turn, for example `claude-opus-5-6`. User messages always have a `null` `model`.

Leave out assistant messages with `provenance.type` set to `client_asserted`. The client supplied them as conversation history and they could not be matched to a captured response, so their authorship is unverified and their `model` is `null`. In Python, with `messages` as the returned `data` array:

```python
from collections import Counter

per_model = Counter(
    m["model"] for m in messages
    if m["role"] == "assistant" and m["provenance"] is None
)
```